An operations engineer is moving a demo chat app to a host where the file generated during provisioning is missing. He needs to know where the agent is defined and how the server finds out which one to use.

The copilot-kit-ag-ui quickstart in the anthropics/claude-quickstarts repository defines its Claude Managed Agent in `agents/financial-assistant.md`, where the frontmatter is the configuration and the prose is the system prompt. The container is defined in `environments/financial-assistant.yaml`. Both are files for `ant apply`, the `ant` CLI command that provisions them and records their IDs in `claude-lock.json`.

The function `loadAgentIds()` in `server/src/resources.ts` reads the agent, with its version, and the environment from `claude-lock.json`. When the lockfile is absent, it reads these variables, which he should set:

```
ANTHROPIC_ENVIRONMENT_ID
ANTHROPIC_AGENT_ID
ANTHROPIC_AGENT_VERSION
```